Jun is a systems administrator who joined a game studio last month. The previous administrator relied on automated actions in Risotto but left no inventory of them. Jun wants to find out which ones exist and then run the right one when a request comes in, preferably from Claude, where he already does his triage.

The Risotto plugin in the Claude marketplace has a pair of tools for this. `list_tools` lists Risotto's automation tools, which gives Jun the inventory that he is missing. `execute_tool` runs one of them. The plugin's listing describes the ability as running "runbooks and automation tools directly from your AI workflow," and it states that scoped permissions and full audit logging are built in. Jun can start with `list_tools` to see what is available and follow with `execute_tool` for the one that fits the request.